Usage and credit reports are kept from Claude in the Ask Claude panel of the Claude for Government admin portal when two conditions hold together for one setting: it is turned off, and it is locked at the tenant level. That setting is **Organization Analytics connector**. Turning it off without locking it leaves the reports readable. Even with both conditions met, Claude remains able to tell that a limit has been hit.